After adding cache control to a Claude API request in Java, a developer will want to confirm that the prompt cache is actually being hit. The evidence is in the usage data that comes back with the response. With the Claude Java SDK, the two calls to inspect are `response.usage().cacheReadInputTokens()` and `response.usage().cacheCreationInputTokens()`.

```java
Message response = client.messages().create(params);
System.out.println("read: " + response.usage().cacheReadInputTokens());
System.out.println("created: " + response.usage().cacheCreationInputTokens());
```